**Scaling a click point in TypeScript gives me fractional pixels. Round, ceil, or floor?**

Floor. The scaling pattern for a driver built on the beta SDK computer toolset rounds down in both directions. In TypeScript, `Math.floor` wraps each ratio:

```typescript
const SCREENSHOT_SIZE = { width: 1280, height: 720 };
const DISPLAY_SIZE = { width: 2560, height: 1440 };

// x is a screenshot pixel, already checked against the screenshot size
const displayX = Math.floor((x * DISPLAY_SIZE.width) / SCREENSHOT_SIZE.width);
// cursorX is a display pixel
const screenshotX = Math.floor((cursorX * SCREENSHOT_SIZE.width) / DISPLAY_SIZE.width);
```

Python gets the same result from floor division. `x * DISPLAY_SIZE[0] // width` reaches display pixels when `width` is the screenshot's width, and `x * SCREENSHOT_SIZE[0] // width` goes back when `width` is the display's. The y axis works the same way with heights. With these sizes, screenshot point `[640, 360]` lands on display point `[1280, 720]`.